**Seven tools for looking up, cancelling and rerunning CI/CD work**

Listing runs, fetching a run or workflow, and cancelling or rerunning a workflow are the operations named by a group of seven tools available to Claude. Those with "run" as their subject are `list_runs`, `get_run` and `list_run_workflows`. Those centered on a workflow are `get_workflow`, `list_workflow_jobs`, `cancel_workflow` and `rerun_workflow`. All seven belong to the CircleCI connector, listed on the Claude marketplace.